`tools`, `mcp_servers`, `skills` and `metadata` are the collections on a Claude Managed Agents agent, and `agents.create()` caps each one. `tools` holds at most 256 entries. `mcp_servers`, the list of MCP server connections, holds at most 20, and their names must be unique. `skills` holds at most 500. `metadata` holds at most 16 key-value pairs, where a key can be up to 64 characters long and a value up to 512.